An application that reaches Claude through several clouds can set a budget for a task on some of them and not others. It works in beta on Microsoft Foundry, on Google Cloud Vertex AI, on Claude Platform on AWS and on Anthropic's own first-party Claude API, while Amazon Bedrock lacks it. The feature is called task budgets, and requests that use it must carry `task-budgets-2026-03-13` as a beta header.